**Questions and answers: managing Google connectors in Claude**

*Can I keep Google Calendar on while turning Gmail off?*
Yes. Gmail, Google Calendar, Google Drive, Google Docs, Google Sheets, and Google Slides are each switched individually. Click the plus sign in the chat interface, hover over "Connectors," and toggle the ones you want on or off.

*Why is the Drive option disabled in my project?*
The Google Drive connector can add to Files only in private projects, and shared projects have the option disabled. In a private project, go to the Files section, click "+", select "Drive," and then either search recently accessed documents or paste the URL. The document joins the project knowledge that Claude can access when you chat in that project.

*I already connected Google. Why does Claude Desktop ask me to sign in again?*
The live-editing pane, which displays a Google Docs, Sheets, or Slides file next to the chat, needs a Google session to show the file. Claude Desktop obtains it by having you sign in within the pane. Claude on the web instead uses whichever Google account is already signed in to the browser.

*What if my browser is signed in to a different Google account?*
When the account in the pane doesn't match the account connected to Claude, Claude tells you and offers to switch.

*How do I remove email or documents that Claude retrieved?*
Delete the chat. Data retrieved through the connectors is stored on Anthropic servers and retained with its associated chat, so removing the chat removes that data.